`Console.WriteLine()` and `Console.Write()` send their text to standard output (stdout), and for that reason they must never appear in a STDIO-based Model Context Protocol (MCP) server written in C#. A STDIO server is one that uses standard input/output as its transport. Anything extra written to stdout corrupts the JSON-RPC messages and breaks the server. The prohibition is specific to STDIO, since an HTTP-based server can log to standard output safely.

```csharp
// Never do this in a STDIO-based MCP server
Console.WriteLine("Processing request");
```